Every cluster change at an electric-scooter fleet company goes through Argo CD. An engineer following a troubleshooting fix needs the initial configuration step of Claude's connection to the battery-monitoring tools to execute once more.

Argo CD installs of a Claude Enterprise MCP tunnel control this with the `setup.skip` value:

1. Set `setup.skip: false`.
2. Start a full sync. If the previous sync failed at setup, start it the way the troubleshooting fix for that failure describes.
3. If you use your own certificate authority (CA), set `setup.skip` back to `true` afterward.

Leave the `mcp-tunnel` Secret in place, because it can hold a CA already on the tunnel that setup keeps. Setup doesn't run when the certificate option is your own server certificate. When it passes, finish any install or procedure it interrupted. A research preview tunnel must be on release 3.0.0 or later.